**`disableFeatureDiscovery` in Claude Desktop on 3P**

`disableFeatureDiscovery` is a boolean managed-configuration key for Claude Desktop on 3P, the third-party deployment of the desktop app. The app labels it "Hide feature announcements". It defaults to false and has been available since version 1.21459.0. When an administrator sets it to true, the app hides feature announcements that the user didn't ask for: the "What's new" nudge that follows an update, and tips about new features. Release notes remain available for any user who opens them.

```json
{ "disableFeatureDiscovery": true }
```